**Does `workflow_run.phase_ended` mean the phase succeeded?**

*I put a green check next to each phase when this event arrives. Safe?*

No. In the Claude Managed Agents beta, a phase is a named stage of a workflow run (an execution of an agent-written program), and `workflow_run.phase_ended` doesn't say whether the phase's work completed. The event fires in two situations: the workflow left the phase, or the run ended and closed a phase that was still open. A neutral label such as "ended" fits better than a success mark.

You can rely on closure, though. Every phase that starts also ends, and its end event comes before the run's `workflow_run.status_ended`, so no started phase is left open after the run finishes.